Contribution metrics is a beta feature of Claude Code for organizations that deploy and manage it across a team. It presents the team's usage patterns and productivity gains in a single dashboard. Among the things the dashboard shows are pull requests (PRs) and committed code that were written with Claude Code's help. Anthropic lists it as part of Claude Code on the Team plan.